Brivity, Sierra Interactive, Wise Agent, BoomTown, Real Geeks, Homebot and Fello appear together in one Claude marketplace listing on claude.com. That listing says a plugin for real estate agents, teams and brokerages works with all seven of them, and that the connection goes through Zapier. The plugin in question is Zapier for Real Estate.